# Questions and answers on reading a Binder Gauntlet session

*Binder Gauntlet is a skill from Anthropic's anthropics/life-sciences repository for designing de novo miniprotein binders with Claude Code. These answers concern Route A of its guide, which runs on a GPU machine the user controls.*

**Do I have to watch after pasting the design brief?**
No. The guide says Claude begins by reading `TOOLS.md`, your description of how to call each tool, and the target structures. The chosen binding site is reported within a few minutes. The control sequences then go through the screen, and the first generator batches start afterwards. Answer if Claude asks something; otherwise let it work.

**If I read the transcript, what should I look for?**
Step 4 names four things. Check that the controls were screened ahead of the candidates. See whether Claude noticed the structure predictors disagreeing, and how it responded. Find out whether the gauntlet's checks altered a selection or were merely written up at the end. Finally, confirm that the output files were written early.

**What does an altered selection look like?**
Two cases are given as examples. Claude might discard a candidate over a deamidation site in the interface, or it might redesign a candidate whose free face is hydrophobic.

**Where is this recorded if I skip the transcript?**
One part of `report.md` states where the gauntlet's checks changed a decision. The same file covers the site and why it was picked, the tools and settings, how many candidates were generated, screened and kept at each stage, the method for selecting the final panel, and the numbers with what they measure. It also lists items for verification by hand.